Asking "How do I hang a picture frame in my room?" and requesting help with a multi-step project differ greatly in size, yet Claude accepts both. Analysis, creative writing, coding, and technical tasks also count among the complex requests a person can make. Whatever the scale, natural and conversational wording works best, as if talking with a friend or coworker. The term for these messages to Claude is prompts.